**Why would `mcp_servers: null` be rejected at session creation in Claude Managed Agents? I understood that null clears a field.**

It does clear most fields, but `mcp_servers` comes with a condition. In Claude Managed Agents (beta), an `agent_with_overrides` object that clears `mcp_servers` gets a 400 error if the session's effective `tools` still includes an `mcp_toolset` entry pointing at one of the agent's servers. If your request omits `tools`, the session inherits the agent's list, including those entries.

The fix belongs in the same request: add a `tools` override without the `mcp_toolset` entries, and clear `mcp_servers` alongside it. Because a `tools` override replaces the agent's list in full, include every other tool that the session should keep.